**Is there a sample codebase in the Claude cookbooks repo that goes with the Managed Agents PR review material? What's in it?**

Yes. The `anthropics/claude-cookbooks` GitHub repository includes example data for Claude Managed Agents, Anthropic's hosted runtime for stateful, tool-using agents, and one piece of it is a sample codebase called tinyshop. It sits at `managed_agents/example_data/pr_review/tinyshop`. Its README describes it as "a small shop service" covering a catalog, stock, orders, coupons, payments, shipping, emails and reports. The rules that the tinyshop code must keep are written in a file named `RULES.md`.